Medium is the level of thoroughness that Opus 5.5 uses on the Claude API when a request does not choose one. That value is specific to Opus 5.5: another model, or another generation, can have a different default and a different set of levels to pick from. The setting in question determines how much the model spends on thinking, text and tool calls, and it is called effort (`output_config.effort`).